A junior equity analyst covers a company that reports its quarter next week, and her portfolio manager wants a note beforehand on what could push the shares up or down. Anthropic's anthropics/financial-services GitHub repository has a skill for this job. The `earnings-preview` skill, part of the `earnings-reviewer` agent plugin, has Claude build pre-earnings analysis with estimate models, scenario frameworks and key metrics to watch.

The timing is the point: the skill is meant for use before a company reports quarterly earnings. It serves three purposes, which are preparing positioning notes, setting up bull and bear scenarios (the optimistic and pessimistic cases), and identifying what will move the stock. The repository states that its agents draft work product for review by a qualified professional and do not make investment recommendations, so the analyst's note still needs human sign-off.